**Network secrets in Claude Code cloud environments**

Claude Code sessions in a cloud environment run inside a virtual machine (VM). When Claude has to call an API from such a session, the request may need a credential, such as an API key or a token. Anthropic's changelog announced a feature called network secrets for this situation. A user stores the API key or token as a network secret on the cloud environment, and from any session in that environment Claude can call the API and use the key without seeing it.

The mechanism depends on where the key is attached. The request first leaves the session's VM. Anthropic's agent proxy then adds the stored key, provided that the request is going to a host the user listed. A request to a host that is not on the list does not meet that condition, so the key is not added to it. Because the proxy does this work after the request has left, the key stays outside the VM.

Network secrets did not replace environment variables. Environment variables still work in Claude Code cloud environments, with the property that anyone who uses the environment can read its variables. Anthropic describes network secrets as "a second option that keeps a key out of the VM." A cloud environment therefore offers two ways to hold a credential. A value in an environment variable is readable by the people who use the environment, while a network secret is supplied by the agent proxy on requests to listed hosts and is not seen by Claude.